**We verified the MCP tunnel release at first install. Does `docker pull` or `helm upgrade` handle signature checks from here on?**

They don't. Anthropic's release workflow signs three artifacts for the Claude Enterprise MCP tunnel: the Helm chart, the `tunnel-gateway` image (the proxy) and the `tunnel-client` image. None of Helm, Argo CD or Docker checks those signatures, so a pull, upgrade or sync going through tells you nothing about them.

Treat verification as a step you repeat: check the signatures yourself, with cosign 3 or later, before every install and before every upgrade. Your first-install check covered only the release you deployed then.